A ski resort's snow-report generator runs on three machines, and each has a slightly different start command with an ID and a key pasted in. The developer wants one identical command everywhere, with the values supplied by each machine's configuration.

These machines serve a self-hosted Claude Managed Agents environment through the `ant` CLI worker, the process that polls for work and executes the agent's tools. When the matching flags are omitted, `ant beta:worker poll` reads `ANTHROPIC_ENVIRONMENT_ID` and `ANTHROPIC_ENVIRONMENT_KEY`:

```sh
export ANTHROPIC_ENVIRONMENT_ID=env_...
export ANTHROPIC_ENVIRONMENT_KEY=sk-ant-oat01-...
ant beta:worker poll --workdir /workspace
```

For a one-off run with a different key, the exported variable can stay as it is. Passing `--environment-key` overrides it:

```sh
ant beta:worker poll --workdir /workspace --environment-key sk-ant-oat01-...
```

The same precedence means that a leftover `--environment-key` flag in an old script wins over a newly exported key.